**Passing a failing log to a Claude Code scheduled task**

A data engineer named Olumide has a saved cloud job that investigates broken nightly imports. Each failure is different, so he has been editing the job's instructions by hand to paste in the latest error.

Claude Code cloud scheduled tasks (formerly routines, in research preview) don't need that. The request body of a task's `/fire` endpoint, which its API trigger provides, takes an optional `text` field for run-specific context, such as a failing log or an alert body. The task gets it alongside its saved prompt.

```json
{"text": "Import job failed at step 3: connection timed out."}
```

The value is freeform and is never parsed. If Olumide sends JSON or another structured payload as `text`, the task receives one literal string. The text arrives labeled as untrusted data in a `<routine-fire-payload>` block, so his saved prompt has to refer to that block for the task to act on it.